Only the working folder is writable for the service account on a dairy cooperative's server, which was enough until the herd-feeding agent started remembering each farm's routines. Now the log says:

```
cannot create the memory store's folder
the worker host must make this mount path writable
```

The routines are kept in a memory store, which Anthropic stores and copies into the sandbox for the session. In a Claude Managed Agents self-hosted environment (beta), the SDK's `EnvironmentWorker` (Python, TypeScript or Go) downloads each store to `/mnt/memory/<store-name>/`. The message means that the worker user can't create directories under `/mnt/memory`.

One command line resolves it, with the account that runs the worker in place of `<worker-user>`:

```bash
mkdir -p /mnt/memory && chown <worker-user> /mnt/memory
```

A session already left `idle` by this error needs a `user.interrupt` afterwards, which re-queues its work so that the next claim retries the mount.